Who updates a federation issuer's signing keys? If they're pasted inline, you do, and they rotate only when you edit the configuration. Anthropic's Terraform provider lets a Claude API Workload Identity Federation issuer find its keys through OIDC discovery instead, which is the recommended approach. Avoid putting inline keys in the issuer's `jwks` attribute.